The test plan for a library that writes online-shop product descriptions is a grid: hosting platforms across the top, Claude models down the side. Its author has filled most cells outside the first column with question marks, expecting each cloud to support a different subset.

For the Messages API, the direct prompting interface that the library relies on, support isn't broken out that way. One entry covers seven platforms together: the Claude API, Amazon Bedrock, Amazon Bedrock (bedrock-runtime), Claude Platform on AWS, Claude Models on Google Cloud (Anthropic managed), Claude Models on Google Cloud (Google managed), and Microsoft Foundry. That shared entry reads "Available" for all models.

The author can replace the question marks with that one status in all seven columns. The entry describes availability of the Messages API itself, so it doesn't settle the support of any other Claude Platform feature that the library might add later.